A freelance ghostwriter is capped at a handful of clients because each one needs interviews, drafting and repurposing. He wonders how far a one-person practice could stretch.

Anthropic's case study on Pressmaster, which uses Claude to produce thought leadership content, reported that independent operators managed 15 to 25 clients each through the platform. Their routine was to send interview prompts, collect the client's insights, and leave generation and repurposing to the system. The case study says this opened a category of work that had not been economically viable before. Small teams went further: groups of three handled as many as 50 clients. The change in scale was most visible for agencies and freelancers, according to the case study.